**Single-pass substitution of injected commands in Claude Code skills**

Substitution of `` !`<command>` `` placeholders, the dynamic context injection syntax of Claude Code skills, happens once over the original skill file. Claude Code runs each command and inserts its output as plain text. That inserted text isn't scanned again, so a command has no way to emit a new placeholder for a later pass to expand. Only the placeholders written in the skill file itself are ever candidates for execution.